**Two mistakes to avoid with per-system values on a managed MCP server**

The first mistake is writing only the list items that differ on macOS or Linux. Claude Desktop on 3P swaps in the system-specific value for the entry's entire value, so an `args` list given for one system must contain every argument. The second mistake is moving paths too early. App versions that predate the feature apply the entry's own values everywhere, which would hand a Windows path to a Mac, so bring macOS and Linux devices up to date first. Both rules concern the `platformOverrides` key of a `managedMcpServers` entry.